**I build agent systems for a living. What did Zingage find in Claude that mattered for orchestration?**

Anthropic's case study on Zingage, which evaluated Claude Sonnet 4.5 and Claude Opus 4.5 for its home care agents, credits two capabilities. Structured tool calling stood out first: it gave Zingage the precision to orchestrate across an electronic medical record (EMR), a phone system, and multiple communication channels while keeping protected health information (PHI) properly contained. Contextual reasoning was the second. It let Zingage build agents that weigh genuine tradeoffs rather than pattern-matching to the most common response. One example is deciding whether to contact a dementia patient's family or to restaff the shift silently.